Before ordering build machines, a university lab technician wants to check that the hardware and toolchain will suit a student project that joins Zoom sessions from C++ code on Linux.

The Zoom plugin's video-sdk/linux skill lists system requirements for the Zoom Video SDK for Linux. The operating system should be Ubuntu 20.04+, Debian 11+ or a compatible one. The architecture can be x64, which the skill recommends, or ARM64. The compiler should be GCC 9+ or Clang 10+, and CMake should be 3.14 or later.

The technician's usual image preinstalls Qt5 from the package manager, and here the skill gives a warning. Qt5 comes bundled with the SDK, and system Qt5 should not be installed. The skill instead copies the bundled libraries from the SDK package and creates symlinks:

```bash
cp -r samples/qt_libs/Qt/lib/* lib/zoom_video_sdk/
cd lib/zoom_video_sdk
for lib in libQt5*.so.5; do ln -sf $lib ${lib%.5}; done
```